**Migration guide: rewriting a C# tool runner service in Java**

Both Anthropic's C# SDK and its Java SDK include the tool runner, a beta helper that runs Claude's tool calls in a loop. Two lines of the C# pattern have no direct Java twin.

The C# service passes its tools as a second argument, after the request parameters, and gets the final message from `RunUntilDoneAsync()`:

```csharp
var runner = client.Beta.Messages.ToolRunner(
    new MessageCreateParams
    {
        Model = Model.ClaudeOpus5_6,
        MaxTokens = 1024,
        Messages = [new BetaUserMessageParam { Content = "What's 15 + 27?" }],
    },
    [getWeatherTool, calculateSumTool]
);

var finalMessage = await runner.RunUntilDoneAsync();
foreach (var block in finalMessage.Content)
{
    if (block.TryPickText(out var textBlock))
    {
        Console.WriteLine(textBlock.Text);
    }
}
```

In Java, the tools move into the builder through `.addTool(...)`. No shortcut like Python's `until_done()` exists there, so the port loops over every message and keeps the last one:

```java
BetaToolRunner runner = client.beta()
    .messages()
    .toolRunner(MessageCreateParams.builder()
        .model(Model.CLAUDE_OPUS_5_6)
        .maxTokens(1024)
        .addUserMessage("What's 15 + 27?")
        .addTool(getWeather)
        .addTool(calculateSum)
        .build());

BetaMessage finalMessage = null;
for (BetaMessage message : runner) {
    finalMessage = message;
}
for (BetaContentBlock block : finalMessage.content()) {
    block.text().ifPresent(textBlock -> IO.println(textBlock.text()));
}
```

The stopping rules carry over unchanged. The runner continues until Claude replies without requesting a tool, or until it hits the iteration cap when one is set (`maxIterations` in C#, `.maxIterations()` in Java). A `break` ends iteration at any point, so the Java loop should contain none if its purpose is to reach the final message. After an early `break`, the variable holds only the message seen most recently.